**Q: Can I use a Mythos model with background compaction on Claude Platform on AWS?**

No Claude Mythos model is listed for the feature on that platform. Background compaction, where a summary request runs alongside the ongoing conversation and is swapped in on arrival, is in beta on Claude Platform on AWS through the Messages API, with the `compact-2026-09-04` beta header. The supported models come from four families: Claude Fable 5.2, Fable 5.1 and Fable 5; Claude Opus 5.6, Opus 5.5, Opus 5, Opus 4.8, Opus 4.7 and Opus 4.6; Claude Sonnet 5.6, Sonnet 5.5, Sonnet 5 and Sonnet 4.6; and Claude Haiku 5.5. Other platforms, including the Claude API, do list Mythos models for it.